**Why some environment records show no settings**

An environment activity in the Claude Compliance API feed (`GET /v1/compliance/activities`) may have a `config` holding nothing but a `type`. That is the defined shape for self-hosted environments (`byoc`) and for environments representing a machine the customer runs (`bridge`). Networking mode, allowlist size, init script size and SHA-256 digest, and counts of environment variables and packages are reported for environments hosted by Anthropic, whose config type is `anthropic_cloud`.